**`--tools` with Grep and Glob in Claude Code**

The `--tools` flag of Claude Code changed its handling of the names Grep and Glob in version 2.1.162, released on June 3, 2026. On native builds with embedded search, explicitly listing Grep or Glob began providing those dedicated search tools. Before that release, such builds silently ignored the two names.